Deleting a Claude Managed Agents session on Amazon Bedrock (beta) ends every open connection to `GET /anthropic/v1/sessions/{session_id}/events/stream` for that session, and nothing more is ever emitted for it. A client recognizes this ending by an event whose `type` is `session.deleted`. Besides `type`, that event carries a string `id` and a `processed_at` timestamp in date-time format that records the moment of deletion.